Every evening, Malik wants a small script to record what Claude Code is working on across his research code, along with the background jobs that finished during the day. Copying this from the screen by hand has become tedious.

The `claude agents` command normally opens agent view, Claude Code's interface for monitoring and dispatching parallel background sessions, which requires an interactive terminal. For scripting, the `--json` flag prints active sessions as a JSON array:

```bash
claude agents --json
```

That output covers active sessions. To get finished work too, Malik adds `--all`, which also includes completed background sessions:

```bash
claude agents --json --all > sessions.json
```

His script can then parse `sessions.json` as an ordinary JSON array.